**Controlling which extensions an organization's users can access**

An organization owner may want to add a custom-built extension to the organization and also limit which extensions people can use in Claude Desktop. Both are possible with desktop extensions, the packages that run Model Context Protocol (MCP) servers locally. The owner uploads the custom extension to the organization, and user access is governed through the desktop extension allowlist.